A beekeeping cooperative wants Claude to read hive inspection notes and flag colonies that look weak. Its Go developer opens the job by asking Claude Platform to start a working run, expecting to describe the assistant in that same call, and finds there is nothing for the run to point at.

In Claude Managed Agents, that run is a session, and a session needs an agent that already exists. The agent is the stored object carrying the model, system prompt and tools. With the Anthropic Go SDK, `client.Beta.Agents.New()` always comes first:

```go
agent, err := client.Beta.Agents.New(ctx, anthropic.BetaAgentNewParams{
    Name: "Hive Reviewer",
    Model: anthropic.BetaManagedAgentsModelConfigParams{
        ID: "claude-opus-5-6",
    },
    System: anthropic.String("You review hive inspection notes."),
})
if err != nil {
    panic(err)
}
```

The session, started with `client.Beta.Sessions.New`, then names that agent through its `Agent` parameter:

```go
Agent: anthropic.BetaSessionNewParamsAgentUnion{OfString: anthropic.String(agent.ID)},
```

Starting a session never replaces the creation step.